In Claude Managed Agents, `effort` controls how many tokens Claude spends when responding. The field can go in two places: on the agent's model object, or in a session's model override. Leaving it unset applies a default level. For some models, that Managed Agents default is not the level that the Messages API would apply to the same model.